Ten percent, five percent or two and a half percent of base input: what a prompt cache read costs depends on which Claude model serves it. The 2.5% rate covers Claude Fable 5.1, Fable 5.2, Mythos 5.1 and Mythos 5.2, and the 5% rate covers Claude Sonnet 5.5, Sonnet 5.6, Opus 5.5 and Opus 5.6. The 10% rate, which comes to $1 per million tokens on a $10 base, applies to the verification-gated Claude Mythos 5.